Tom, a freelance designer, asked Claude to fix a signup form in a local session in the Code tab of Claude Desktop. The chat shows that a server started, but no window with the page appeared, and he suspects three old servers are still running.

Clicking **Open** on the server's card in the chat brings up the Browser pane, the built-in browser where the running app appears. Tom can use the form directly in that pane. He can also watch Claude check its own work as it takes screenshots, inspects the DOM, clicks elements, fills forms and fixes the issues it finds.

For the leftover servers, the pane's header has a **Dev servers** menu. It starts or stops individual servers and can stop all of them at once. That menu isn't available in SSH sessions.